For a quarterly slide, the founder of a sheet-music transcription tool wants a single September token total per model. Her old script fetched daily figures from the legacy Usage and Cost API, where `bucket_width` defaulted to `1d`, and summed them itself.

That summing step can go. In the Usage and Cost Analytics API (beta), `time_bucket_width` has no default, and leaving it out returns totals for the whole range. In Python:

```python
client = anthropic.Anthropic()

rows = client.beta.organization.analytics.usage.list(
    starting_at="2026-09-01T00:00:00Z",
    ending_at="2026-10-01T00:00:00Z",
    group_by=["model"],
)

for row in rows:
    print(row.group.model, row.usage.total_tokens)
```

Daily rows now have to be requested, by adding `time_bucket_width="1d"`. Two rules apply once a width is set: `ending_at` becomes required, and a request with one-minute (`1m`) buckets can span no more than 24 hours.